Six months into his first job, an apprentice electrician notices three letters on his credit card statement, APR, and has no idea what they stand for or whether they are costing him anything.

With his card connected to Personal Finance in Claude, a beta feature Anthropic announced on November 5, 2026, he can type: "What's an APR, and what has mine cost me this year?" Claude first explains the term, then adds up the interest he has been charged. The feature works this way generally. Its answers come in everyday language and draw on the user's own balances and transactions, and Claude explains any financial term that is new to the person asking. Since Claude can make mistakes, Anthropic advises checking important figures with the bank.